`[]anthropic.TextBlockParam` is the type that the Claude Go SDK gives to `System`, the system prompt field of a Claude API request. Since the prompt is a slice of text blocks, the prompt caching marker `CacheControl` is set on a block within it. Marking the final block caches the tools and the system prompt together.

```go
System: []anthropic.TextBlockParam{
    {Text: instructions},
    {
        Text:         referenceText,
        CacheControl: anthropic.NewCacheControlEphemeralParam(),
    },
},
```